To adopt a newer Claude model without surprises, settle several questions before production traffic moves. Does the model carry data retention requirements? Have your prompts been audited against it? How do its score and its cost per completed task compare with your current model's? One more step guards against errors, which can appear when the model ID is the only thing edited in the application. That step is working through the migration guide for the specific Claude model you are moving to.